Four tool names appear together on one plugin listing in the Claude marketplace: `describe`, `discover`, `dispatch` and `dispatch_readonly`. Two of the names share the word dispatch, and the second of those adds the suffix `_readonly`. This set of four belongs to the Salesforce Headless 360 MCP Server, which its listing on claude.com labels "Salesforce - Beta" and identifies as a Beta Service.